For an agent that cleans up lab data on a university server, a research engineer has begun writing a `while` loop: ask Anthropic for work, figure out which tool is wanted, run it, repeat.

The Anthropic SDK already has this loop. `EnvironmentWorker` is the primary way to run a worker for a self-hosted environment in Claude Managed Agents, where tools execute on your own infrastructure. It wraps the poll -> dispatch -> tool-execute cycle. Its `.run()` method is the always-on form and keeps looping until it is cancelled.

In Python, inside an async function where `client` is an `AsyncAnthropic` authenticated with the environment key:

```python
from anthropic.lib.environments import EnvironmentWorker

worker = EnvironmentWorker(
    client,
    environment_id=environment_id,
    environment_key=environment_key,
    workdir="/workspace",
)
task = asyncio.create_task(worker.run())
```

Cancelling `task` ends the loop.